**Q: Go SDK, Claude Managed Agents. Where do I register an MCP server's address?**

Register it on the agent, when you call `client.Beta.Agents.New` in the SDK's beta namespace. `anthropic.BetaAgentNewParams` has an `MCPServers` field, which takes a slice of `anthropic.BetaManagedAgentsURLMCPServerParams`. Each element describes one MCP (Model Context Protocol) server with a `Name` and a `URL`:

```go
MCPServers: []anthropic.BetaManagedAgentsURLMCPServerParams{{
    Name: "github",
    URL:  "https://api.githubcopilot.com/mcp/",
}},
```

The `Name` value, here `"github"`, is the label that an MCP toolset entry in the agent's `Tools` list refers to through `MCPServerName`. Leave tokens out of this declaration, since credentials are kept in a vault that the session attaches.